An IT coordinator at a logistics firm has been asked to get Claude ready for the operations staff, and he wants to know what to type. He is setting up the Operations plugin from Anthropic's GitHub repository anthropics/knowledge-work-plugins, which handles work such as vendor reviews, change requests and runbooks. Installation takes two commands, run in this order:

```bash
claude plugin marketplace add anthropics/knowledge-work-plugins
claude plugin install operations@knowledge-work-plugins
```

The first command adds the repository as a plugin marketplace. The second installs the plugin itself, identified as `operations@knowledge-work-plugins`, with the plugin name before the `@` sign and `knowledge-work-plugins` after it. The plugin he ends up with is primarily designed for Cowork, Anthropic's agentic desktop application, and it also works in Claude Code.